The iQuota Hotels plugin in the Claude marketplace includes two items. The first is a connector named Iquota Hotels, which connects to iquota.io. The second is a component named `iquota-hotels`, which searches live availability and books independent hotels, apartments and villas directly with the property through the iQuota tools. Its description says to use it when a traveller asks to find or book a place to stay.